# Anthropic's Prompt Evaluations Course and Its Place in the Curriculum

Anthropic publishes five educational courses in the GitHub repository anthropics/courses. One of them, kept in the `prompt_evaluations` folder, is devoted to prompt evaluations, often shortened to "evals". Its purpose is to teach learners how to write production prompt evaluations that measure the quality of their prompts. Anthropic describes the course as comprehensive and says that across nine lessons learners will find everything they need to know to implement evaluations successfully in their workflows with the Anthropic API.

The repository suggests an order for completing its five courses, and Prompt evaluations is fourth. Three courses come before it. Anthropic API fundamentals teaches the essentials of working with the Claude SDK, such as getting an API key, working with model parameters, writing multimodal prompts and streaming responses. The Prompt engineering interactive tutorial is a step-by-step guide to key prompting techniques. Real world prompting shows how to incorporate those techniques into complex, real world prompts. After Prompt evaluations comes the fifth course, Tool use, which covers implementing tool use in workflows with Claude.

A learner who follows this sequence therefore studies the API and the writing of prompts first, and then turns to measuring how good those prompts are.

Order also matters inside the evaluations course. Anthropic recommends starting from the beginning with the first lesson, "Evaluations 101". The reason it gives is that each lesson builds on key concepts taught in previous ones.